"Tasks stabilization and core protocol promotion" is an active work item of the Tasks and Events Working Group in the Model Context Protocol (MCP) project. It covers stabilizing the `io.modelcontextprotocol/tasks` extension and promoting it into the core MCP protocol. The group's charter gives its status as In Progress and leaves the target date empty. Its champion is Luca Chang of Amazon Web Services, whose GitHub handle is @LucaButBoring.